**Security Center made me answer a question before it saved my attestation. Where does that text go, and can my export job fetch it?**

Your answer is stored with the attestation as its comment, which holds up to 2,000 characters. The Security posture page in claude.ai (headed Security Center) can ask a question when someone attests to a control, and in some cases the answer is required.

An export job built on the Compliance API cannot fetch it. The current-results endpoint returns no comments. Activity Feed activities never include the comment, and they give no sign of whether one was written. Plan your export without a comment field, and without a has-comment flag either.